Three storage locations come with every Claude Managed Agents sandbox pod that runs self-hosted on Kubernetes: 2 GiB at `/mnt/memory` for the session's memory stores, 2 GiB of scratch at `/tmp`, and a 10 GiB `ReadWriteOnce` volume at `/workspace`. For compute, a pod asks the cluster for half a CPU and 1 GiB and cannot exceed 2 CPU or 4 GiB. These figures are the defaults of the `cma-sandboxes` Helm chart. An operator changes the volume's capacity with `sandbox.workspace.size` and the requests and limits with `sandbox.resources`.